**Worked example: one eval run of an invoice agent**

Anthropic's article "Don't let infrastructure slow down your agent build" follows a hypothetical agent for a manufacturer's accounts payable team. The agent investigates invoice exceptions, which are supplier invoices that don't match the purchase order or goods receipt behind them. The article says such an agent must be evaluated before any production launch, on realistic data, through the same gateway and runtime it will use in production.

A run proceeds like this. Closed cases from a frozen copy of the data load into the test case schema next to cases the experts wrote. The evaluation harness takes those test cases and an agent config and starts trials in the agent runtime, which runs the agent at scale and behaves the same way in evals and production. When the agent makes tool calls, they pass through the MCP gateway. The gateway is the agent's one governed way to reach systems and chooses between frozen copy and production; during this eval, the calls go to the frozen copy.

Transcripts are stored in the observability platform, where experts review them. Expert judgment is the main dependency here. The accounts payable team would struggle to document years of career knowledge on request, but it can read what the agent concluded about one exception and say, "that's wrong, a small overage from this supplier is always the freight surcharge." The experts' new test cases and rule fixes go into the next run.

The evals also give the team target outcomes and a bar to build against while it iterates on the agent's specification, a process known as "hillclimbing."